At a company hack day, Tomasz has cloned Anthropic's agent-sdk-workshop repository to try the exercise about an on-call assistant. He has changed into the `02-breakouts/sre-agent` folder and is looking through it for something to execute.

He is in the wrong directory. The SRE / Incident Response Agent breakout is started from the root of the repository, using the `workshop` script with the breakout's name:

```bash
./workshop breakout sre-agent
```

Tomasz goes back up to the top level of the clone and runs that command. It launches the breakout in which an agent investigates production alerts, correlates metrics with deploys and walks through runbooks, all on mock data. A good first message is the breakout's default test prompt, "checkout is alerting on error rate, investigate".